**Synchronized output on terminals that auto-detection misses**

Claude Code relies on auto-detection for synchronized terminal output, and that detection misses some terminals, such as `eat` in Emacs. A manual override for these cases came with version 2.1.129 on May 6, 2026. To force the feature on, give the environment variable `CLAUDE_CODE_FORCE_SYNC_OUTPUT` the value `1`:

```bash
CLAUDE_CODE_FORCE_SYNC_OUTPUT=1 claude
```